A project pinned to an `@anthropic-ai/sdk` release before 0.136.0 can still stream a weather tool's arguments through the Claude beta tool runner for TypeScript. The tool is built first, and the flag is then added to a copy of it by object spread. From 0.136.0 onward the spread is unnecessary, because `eager_input_streaming: true` can sit beside `name`, `description`, `inputSchema` and `run` inside the `betaZodTool` call.

```typescript
// Before 0.136.0
const getWeather = {
  ...betaZodTool({
    name: "get_weather",
    description: "Get current weather for a location",
    inputSchema: z.object({
      location: z.string().describe("City and state, e.g., San Francisco, CA"),
    }),
    run: async ({ location }) => `72°F and sunny in ${location}`,
  }),
  eager_input_streaming: true,
};
```